Before tax materials reach the accountant, the business owner looks them over, so the deliverable works as a review page. That purpose settles the format when the owner's stored output preference is "Best for skill": Claude uses the visual artifact, an HTML cover page for the packet. The choice and its reasoning come from `tax-prep`, the tax preparation skill in Anthropic's small-business plugin.